A consultant takes over a client's wallets without knowing which DeFi protocols they use. The TRES query for current positions, `getStatelessWalletsPositions`, returns empty results unless a protocol is named in its `application` filter, so he needs that list first.

The `tres-asset-balance-validation` skill in the TRES Finance plugin for Claude Code handles this with a discovery step. It first fetches DeBank's `all_complex_protocol_list` for each wallet to discover which protocols have positions. It then maps the DeBank protocol names to TRES application names, which the skill describes as lowercase and hyphenated, as in `"aave-v3"` or `"uniswap-v4"`. Those mapped names supply the `application` values for the TRES position queries, which the skill batches together using GraphQL aliases.